**A repo got renamed on GitHub, and my saved Claude Tag Bundle list still has the old name. Worst case that entry just does nothing, right?**

The worst case is unintended access. A renamed repository's former name can grant access to another repository that took the name. Suppose `acme/api` was renamed and a different repository is now called `acme/api`: sending your saved list can give Claude access to that other repository wherever the Bundle is attached in Slack.

Whenever you store a Bundle's repository list, read the current lists first, update the stored names from that fresh read, and only then send the update. In Python, the read is `client.beta.organization.claude_tag.bundles.repositories.retrieve("capp_011CZkZjLP1cWxj5EtMmdgbq")`. The Claude Tag API is in beta, for Claude Enterprise organizations only.